A full brief for the receiving agent, a workspace kept isolated, progress updates that can be watched, and results sent back up the chain are the four elements a Claude marketplace listing describes for delegating work to another AI agent. They belong to a skill named `delegating-to-agents`, which is the single skill that the Delegating to Agents plugin includes.